**Troubleshooting: settings that do not carry over to Claude Haiku 4.5**

*An effort value was copied from another model's configuration.* Claude Haiku 4.5 does not support the effort parameter. Effort steers adaptive thinking, in which the model itself decides how much to think, and that mode belongs to the current lineup. Haiku 4.5 uses manual extended thinking instead: set `thinking.type: "enabled"` and give a budget with `budget_tokens`.

*A batch job was planned for 300k output tokens.* That ceiling is a beta feature of the Message Batches API, enabled by the `output-300k-2026-03-24` header. It covers Claude Haiku 5.5; Sonnet 5.5, 5 and 4.6; and Opus 5.5, 5, 4.8, 4.7 and 4.6. Haiku 4.5 is not one of the listed models.

*The Google Cloud model ID came from the wrong offering.* Check who manages it. Claude Models on Google Cloud (Google managed) identifies Haiku 4.5 as `claude-haiku-4-5@20251001`. Claude Models on Google Cloud (Anthropic managed) identifies it as `claude-haiku-4-5-20251001`.

*An AWS or Foundry model ID was reused across platforms.* Match it against this list:

- Amazon Bedrock: `anthropic.claude-haiku-4-5`
- Amazon Bedrock `bedrock-runtime` endpoint: `global.anthropic.claude-haiku-4-5-20251001-v1:0`
- Claude Platform on AWS: `claude-haiku-4-5`
- Microsoft Foundry: `claude-haiku-4-5`

Only the two Bedrock forms contain `anthropic.`, and only the `bedrock-runtime` form starts with `global.` and ends with `-v1:0`.